**Batch API savings on Claude Haiku 5.5: input only?**

*Someone told me the batch discount covers just the prompt side and that generated tokens are full price. My job writes long outputs, so this decides things for me.*

That is mistaken. Requests sent to Claude Haiku 5.5 through the Batch API get a 50% discount on input tokens and on output tokens alike.

To see what that means, start from the standard rates per million tokens (MTok). For prompts up to 100,000 tokens they are $0.10 input and $0.50 output, which halve to $0.05 and $0.25. For prompts over 100,000 tokens they are $0.50 and $2.50, which halve to $0.25 and $1.25. Your output-heavy job receives the same percentage off as an input-heavy one.